**Weird one: I've deleted Claude projects before, but for this old archived project the Delete option just isn't there. Bug?**

It's expected behavior. Archived projects in Claude can't be deleted, and the option to delete appears only once the project has been unarchived.

So do it in two stages. First, go to the archived projects tab at claude.ai/projects, click the three dots ("...") in the upper right corner of the project, and select "Unarchive." With the project active again, open the three dots menu, choose "Delete," and confirm in the pop-up by clicking "Yes, delete."